# Troubleshooting the Anthropic PHP SDK after an upgrade

**Symptom: new spans show up in your traces, and outgoing requests carry trace headers.**
Cause: version 0.58.0 (2026-10-14) of the Anthropic PHP SDK added native support for OpenTelemetry tracing. When an app has registered a global tracer provider, the upgraded SDK uses it to create spans, which are exported together with the rest of the app's traces. The trace context headers on requests come from the global propagator.
Fix: if you do not want this, set `ANTHROPIC_OPEN_TELEMETRY=false` in the environment, or pass `openTelemetry: false` to the client. Either one disables it.

**Symptom: a streaming loop meets an event name that it has no case for.**
Cause: in 0.60.0 (2026-10-20), the client started yielding server-sent events with unrecognized event names.
Fix: add a default branch that skips or logs such events.

**Symptom: Google Cloud requests go to different endpoints.**
Cause: 0.60.0 moved the Google Cloud integration to the v1 endpoints and added the organization endpoint.
Fix: update any test fixtures that assume the earlier endpoints.

**Symptom: PHP reports that `getErrorCode()` is undefined on an `APIStatusException`.**
Cause: the installed version is older than 1.5.0. That release (2026-11-04) added `getType()`, `getAPIMessage()`, `getErrorCode()` and `getDetails()` to `APIStatusException`. It also introduced exception classes for HTTP statuses and for API error codes, error details types, and new error type values.
Fix: upgrade to 1.5.0 or later. An app coming from a 0.x release will pass through the other changes on this page on the way.